Anthropic named Claude Haiku 4.5 as the recommended upgrade when it withdrew an older Haiku model on April 20, 2026. From that date, all requests addressed to the older model were answered with an error. The retired model was Claude Haiku 3, which applications selected with the ID `claude-3-haiku-20240307`.